Update Agent in Claude Managed Agents (beta) can be called with curl against `api.anthropic.com`. The request below sets a new description and system prompt for the agent in `$AGENT_ID`, and passes `version` so that it fails if the server's current version is not 1. The endpoint also accepts an optional `anthropic-workspace-id` header.

```bash
curl https://api.anthropic.com/v1/agents/$AGENT_ID \
    -H 'Content-Type: application/json' \
    -H 'anthropic-version: 2026-10-21' \
    -H 'anthropic-beta: managed-agents-2026-04-01' \
    -H "Authorization: Bearer $ANTHROPIC_API_KEY" \
    -d '{
          "description": "updated",
          "system": "You are a general-purpose agent that can research, write code, run commands, and use connected tools to complete the user'\''s task end to end.",
          "version": 1
        }'
```